Keeping candidates moving toward an offer is the goal that one Claude marketplace listing attaches to its job-posting features. Through the plugin, a recruiter can update a posting with screening questions, with the skills and traits the role requires, and with interview kits. The listing making that claim belongs to Teamtailor, the plugin for working with Teamtailor recruitment data from Claude.